An hour after sending her fundraising dashboard from Claude to Perplexity, Adaeze, who manages donor relations at a community theatre, wants to know how the rebuild went. She is still working in Claude and would like to check from there.

The Perplexity Computer plugin for Claude supports that. When a dashboard is handed off, Perplexity Computer rebuilds it in a new thread, and three kinds of follow-up are available from Claude. Adaeze can read the thread's status and its messages. She can see the files that Perplexity Computer produced. She can also get download links for those files. To keep building on the dashboard itself, she works in the thread in Perplexity, while the status, messages, file list and download links are within reach from Claude.